**A teammate told me `--callback-port` only works if I also pass a client ID to `claude mcp add`. True?**

Your teammate is mistaken: Claude Code accepts the flag either way. Used alone, `--callback-port` fixes the OAuth callback port while dynamic client registration, the mechanism by which Claude Code registers itself with the server automatically, still takes care of the client:

```bash
claude mcp add --transport http \
  --callback-port 8080 \
  my-server https://mcp.example.com/mcp
```

You combine it with `--client-id` when the MCP server needs pre-configured credentials, meaning an OAuth app that you registered yourself in the server's developer portal. Both flags are limited to servers on the HTTP and SSE transports.